The tres-export-3rd-party-contacts skill in the TRES Finance plugin for Claude Code covers the case where its query for unidentified addresses, meaning external counterparties not yet named in TRES, returns nothing. It tells Claude to inform the user of the empty result. The likely explanation, according to the skill, is that all counterparty addresses are already in the TRES contacts list.